**Q: I assumed Claude's voice mode beats dictation any time I'd rather speak than type. Is there a reason to bother with dictation?**

There are three. Voice mode is a spoken exchange, whereas dictation puts your spoken words into the message box as text and Claude replies in writing. First, dictation suits a long, messy request that's already in your head, because speaking is faster than typing and Claude understands even rough phrasing. Second, it lets you look over your prompt and edit it in the message box before it goes to Claude. Third, it's the better pick when you want the response as text: a plan, a table or a draft is easier to work with when you can see, copy or edit it.